**`ANTHROPIC_API_KEY` named in a `Cloud sessions aren't available:` message**

`ANTHROPIC_API_KEY` is an environment variable that a Claude Code session can use in place of your claude.ai login. If the API doesn't accept such a credential during the organization policy request, the shell message on v2.1.296 and later can name it and say to unset it:

```text
Cloud sessions aren't available: api.anthropic.com didn't accept this session's credentials when Claude Code asked for your organization's policy. Cloud sessions use your claude.ai login. ANTHROPIC_API_KEY is set, so this session is using API-key auth — unset it (or run in a shell without it) to use cloud sessions.
```